**Keeping a long background run in Claude Code from stopping early**

During lengthy background work, Claude will sometimes wrap up a turn by summarizing progress while tasks remain unfinished. Claude Code can counter this by having a different model compare the conversation with a stated condition at the end of each turn and returning Claude to work until the condition holds. You state that condition with `/goal`, for example `/goal all tests in tests/auth pass and lint is clean`. Someone who is present in the session seldom has a use for it.